`ant beta:worker poll/run` and `ant beta:environments:work stats/stop` are the Anthropic CLI commands for the work queue of self-hosted environments. Together they drive the queue and monitor it. Both groups sit under the `beta:` prefix, so the CLI sends the `anthropic-beta` header for you. Appending `--help` shows what flags each action takes:

```sh
ant beta:worker poll --help
ant beta:worker run --help
ant beta:environments:work stats --help
ant beta:environments:work stop --help
```